**IP allowlist and key lifetime**

An IP allowlist (beta) restricts the places a key can be used from, but it puts no limit on how long the key keeps working. A Claude Platform organization has two options that are safer than allowlisting alone: setting a short key expiration, or moving to Workload Identity Federation, which replaces keys with short-lived tokens. Claude Enterprise organizations differ here, since an Enterprise Admin API key doesn't expire.